**We have a "no thinking" toggle in our settings page that sends `thinking={"type": "disabled"}`. Will it behave the same on every recent Claude model?**

It won't, so the toggle has to check the model and the effort level. Effort is the `output_config.effort` setting of the Claude API, with levels `low`, `medium`, `high`, `xhigh` and `max`.

Claude Opus 5 accepts `{"type": "disabled"}` only at effort `high` or lower. Combining it with `xhigh` or `max` returns a 400.

Claude Opus 5.6, Claude Sonnet 5.6 and Claude Opus 5.5 have thinking always on. They return a 400 for `{"type": "disabled"}` at every effort level, `low` included. For those three models, omit `thinking` or send `{"type": "adaptive"}`, and offer an effort selector in place of the toggle.